`denied` is the status that the Claude Enterprise Admin API gives a spend limit increase request after an admin declines it. Such a request is a member's ask, made in claude.ai, for a higher cap on usage credit spending. Following a denial, claude.ai hides that member's request button for 30 days, counted from `resolved_at`, the timestamp of the decision. Admins are not bound by that wait and can raise the member's limit directly at any time. The API is a public beta available to Enterprise-plan organizations that have usage credits enabled.